`BetaManagedAgentsAgentToolsetDefaultConfigParams` carries the default settings of the agent toolset in Claude Managed Agents (beta). In the Anthropic Java SDK, its `permissionPolicy` setter accepts a `BetaManagedAgentsAutoPolicy` to select the auto permission policy. The toolset builder, `BetaManagedAgentsAgentToolset20260401Params`, takes this object in `defaultConfig`, and two `addConfig` calls with `enabled(false)` switch off web fetch and web search. The finished toolset is passed to `.addTool(...)` on the agent builder.

```java
.addTool(BetaManagedAgentsAgentToolset20260401Params.builder()
    .defaultConfig(BetaManagedAgentsAgentToolsetDefaultConfigParams.builder()
        .permissionPolicy(BetaManagedAgentsAutoPolicy.builder().build())
        .build())
    .addConfig(BetaManagedAgentsWebFetchToolConfigParams.builder().enabled(false).build())
    .addConfig(BetaManagedAgentsWebSearchToolConfigParams.builder().enabled(false).build())
    .build())
```